**Guidance on total tokens for a multi-step job**

A research agent that searches, reads and writes across many steps can benefit from knowing how many tokens the whole run is meant to use. Claude Platform lets a developer give Claude such a figure for the entire agentic loop, which helps it regulate itself on long tasks. Treat the number as advice to the model. The feature is named task budgets.